**Decision Guide: Conditional Behavior in /review-contract**

The /review-contract skill of Anthropic's Legal Productivity Plugin (anthropics/knowledge-work-plugins repository) checks a contract against an organization's negotiation playbook. Several of its instructions to Claude apply only under certain conditions. Three questions determine which ones take effect.

**Is the contract written in English?**
If it is in another language, the skill tells Claude to note that fact and to ask the user to choose between a translation and a review in the original language.

**Does the contract run to 50 pages or more?**
The skill treats such a document as very long. Claude is instructed to offer to concentrate on the most material sections first and then carry out a complete review. This is an offer about order of work, and the full review still follows.

**Is a Contract Lifecycle Management (CLM) system connected via MCP?**
This question governs Step 8 of the workflow, CLM Routing.

- When no CLM system is connected, the skill tells Claude to skip the step.
- When one is connected, the skill assigns Claude three tasks:
  1. Recommend the appropriate approval workflow, judged by the contract type and the risk level.
  2. Suggest the correct routing path. The examples given are standard approval, senior counsel and outside counsel.
  3. Note any approvals that are required because of the contract's value or its risk flags.

A short English-language contract reviewed with no CLM connection meets none of these conditions, so no language question, no staged-review offer and no routing recommendation applies to it.